**Q: Does Addepar MCP respect each user's existing Addepar permissions? I believe it does.**

Your belief matches what the Addepar MCP listing on the Claude marketplace says. It describes the connector's access as permission aware, in these words: "Permission aware access helps limit the information retrieved to what each user is authorized to see." In other words, what Claude pulls from Addepar through the connector is meant to follow the authorization of the person asking. The wording is "helps limit," so the listing presents this as a help and does not phrase it as a guarantee. Users connect by authenticating with their Addepar account.